**Can I limit Claude's Microsoft 365 connector to our office network or VPN with a location policy?**

No. Location and network restrictions in Microsoft Conditional Access aren't supported for Claude's Microsoft 365 connector. After a member connects, requests are made by Claude's servers, and in Anthropic's testing those server-side requests always appear to come from Anthropic's IP ranges, wherever the member is. A policy that limits sign-ins to your network or VPN therefore blocks the connector for every member, including people sitting in the office.

The same applies to sign-in frequency policies. If you already run policies of these kinds, you can exclude Anthropic's IP ranges from them.